Auto, the Claude Enterprise model router that chooses among Claude Haiku 5.5, Sonnet 5.5, and Opus 5.5, was roughly cost neutral overall in Anthropic's testing, as reported on December 14, 2026. Results varied by organization. Those that had previously defaulted to smaller models, like Sonnet or Haiku, tended to pay slightly more after enabling Auto.